**`tool_use_id` on a late result**

`tool_use_id` links a late result to the call that produced it. With async tools on the Claude Messages API, a late result is a `tool_result` sent after the call's first result, which had `status: "running"`. Reuse the earlier call's ID and put the block in your next `user` message. The same message may answer a `wait` call too. If the late result is final, `status` can be left out:

```json
{
  "role": "user",
  "content": [
    { "type": "tool_result", "tool_use_id": "toolu_02", "content": "A result arrived." },
    { "type": "tool_result", "tool_use_id": "toolu_01", "content": "Job 12 has finished. FAILED test_login" }
  ]
}
```